On the bus home, a primary school teacher asks Claude on her iPhone to write a parent newsletter as a Word document. She taps "Download", and suddenly she is looking at the newsletter in the Word app. She suspects she pressed the wrong thing.

Nothing went wrong. This is how Claude Mobile treats files made with code execution and file creation, the capability that produces Excel, PowerPoint, Word and PDF files from a chat. On Claude for iOS and Claude for Android alike, tapping "Download" opens the file in one of two places: the system preview or a separate app. A .docx file opening in the Word app is an example of the second case. A colleague who downloads a Claude-made file on an Android phone can expect the same two outcomes. If the teacher needs the newsletter again, it remains downloadable throughout that conversation.